`ONCALL.md` is the file in Anthropic's On-Call Kit that decides which of two urgency tiers applies. A page wakes a human now, while a morning log line waits for the daily summary. Claude reaches tools such as the metrics source or the pager through MCP, a connector protocol. The team's Claude org Owner attaches those MCP connections, as described in the kit's `TAG-SETUP.md`.